Claude Code's `/login` accepts a gateway host only if it is on a private address, so a publicly exposed Claude Gateway cannot serve clients. The Cloud Run Terraform example in anthropics/claude-code reflects this by giving the service no public URL: its `ingress` variable is internal-only by default. Whoever performs the two-pass OAuth bootstrap must therefore do it from within the VPC, or from a corporate network that is PSC-connected (Private Service Connect).